**Unresponsive server toggles and failed connections on Windows**

A server toggle that does nothing when clicked, or a server that never connects, can be diagnosed in Claude Desktop on Windows by reviewing the server's configuration in your settings and restarting the app. Task Manager shows whether the server process is actually running, and the server's logs may record connection errors. These are the troubleshooting steps for MCP servers on Windows.